The deployment script at a subtitle-generation startup retries any failed Terraform apply automatically. For customer-owned storage in Enterprise Frontier Safeguards (EFS, in beta), where Terraform creates the Amazon S3 bucket and Anthropic's access roles, a retry fixes one kind of failure and does nothing for another.

If the first apply failed partway, running the same apply again creates whatever is missing.

If it failed because another AWS account already has a bucket with the name that was entered, Terraform creates nothing, and repeating the apply won't change that. The startup should read the error before retrying. For a name held by another account, it deletes the storage destination in the Claude Console, connects a new one with another bucket name, and applies with the commands that the dialog gives for it.